**Q: There's a newer Claude Desktop ADMX template than the one we loaded. Are our existing GPOs going to break unless we update?**

They won't break. Profiles and Group Policy Objects built on an earlier Claude template keep working. You need to replace the earlier template when you want a setting that only the new ADMX template lists. In a Group Policy central store, the replacement consists of overwriting two files: `Claude.admx` and `en-US\Claude.adml`. Fresh copies come from Claude Desktop itself: with Developer Mode enabled, choose **Developer → Export Configuration Template…** and the **Group Policy template (ADMX)** format. Intune has a different, multi-step replacement procedure, so the overwrite applies to the central store.